Recording commands issued in the wrong state can be blocked before they reach the Zoom Video SDK for Web. Resuming something that is not paused raises 'Recording not paused', and pausing when nothing is recording raises 'Not currently recording'. Starting fails if `canStartRecording()` is false or recording is already under way. Stopping is allowed from either the recording or the paused state:

```javascript
async stop() {
  if (!this.isRecording() && !this.isPaused()) {
    throw new Error('Not currently recording');
  }

  await this.recordingClient.stopCloudRecording();
}
```

These guards belong to `RecordingManager`, the example class in the Zoom plugin's cloud recording guide.